**Letter to a new teammate: what counts as "the same prompt" for Claude's cache**

Welcome. Our Go service calls the Claude API with prompt caching, which reuses a stored prompt prefix when a later request matches it. Newcomers tend to misjudge what matches, so here is how it works.

The content has to be 100 percent identical. That covers all text and all images up to and including the block marked with `cache_control`. One reworded sentence inside that span is a miss. Hit or miss, caching plays no part in output token generation, so the response is identical to what an uncached request would return.

The serialization has to be stable as well. Some languages, Go and Swift among them, randomize key order during JSON conversion. When we send earlier `tool_use` content blocks back, shuffled keys break the cache even though the data looks equal to us. Verify the key order whenever you touch that code.

The request also has to come from the right place. Different organizations never share a cache, even for identical prompts. On the Claude API, Claude Platform on AWS and Microsoft Foundry, workspaces are isolated from each other too, and each builds its own cache, so traffic in our staging workspace does nothing for production. Amazon Bedrock and Claude Models on Google Cloud (Google managed) isolate by organization only.

We analyze cache hit rates regularly and adjust the caching strategy when they move. When you cannot see why two requests differ, use cache diagnostics: the API compares consecutive requests and reports where the prompt prefix diverged, which replaces many manual checks.